Deleting an argument from a Terraform configuration does not always bring back its default. For a federation issuer managed by the Anthropic Terraform provider, three settings hold on to whatever value they currently have when their lines are removed: JTI single-use enforcement, the method for obtaining signing keys, and the maximum lifetime of an assertion. On the `anthropic_federation_issuer` resource these are `check_jti`, `jwks` and `max_jwt_lifetime_seconds`, in that order.